Three developments pointed JetBrains toward adding a third-party coding agent to its IDEs, as Anthropic's case study tells it. Developers were asking for an open AI ecosystem. Claude Code was gaining traction as a leading standalone agent. And the company's own internal benchmarks, for which no model version is given, consistently showed Claude's superior performance in code generation, documentation and refactoring tasks. The resulting integration was Claude Agent.